**Q: I've used the TestDino plugin for a while. My understanding is that once Claude has worked out which project I mean, it's supposed to stick with that project for the whole chat. Is that correct?**

Yes. The testdino-health skill, which belongs to the TestDino plugin in the anthropics/claude-plugins-community repository, gives Claude two instructions on this. The first is to extract the correct organization and project from the response of TestDino's `health` tool, which confirms connection status along with organization and project access. The second is to reuse the chosen `projectId`, the identifier of that project, for the rest of the conversation. If you settle on a project early and later ask about its test runs, the skill directs Claude to keep using the same `projectId`.